Git submodules in a Claude Code plugin marketplace repository are fetched selectively: when Claude Code clones the marketplace, it gets only the submodules that hold plugin files. Before v2.1.295, it fetched all of them. For a plugin located at the marketplace root, Claude Code makes the choice by reading the paths in the plugin's configuration and the text of the plugin's files. A path that a script builds while running is invisible to that check, which leaves the submodule's directory empty after install.